# How to Review a Participant Join in a React Native Zoom App

These steps check a React Native app that lets users join Zoom meetings as participants through the Zoom Meeting SDK wrapper. They follow the auth guidance in the Zoom plugin for Claude, kept at `partner-built/zoom-plugin` in Anthropic's knowledge-work-plugins repository.

**1. Confirm the two calls.** The plugin gives the participant join flow as SDK initialization followed by the join itself:

```
initSDK(jwtToken)
joinMeeting(meetingNumber, password)
```

Here `jwtToken` is the Meeting SDK JWT that authorizes the SDK, while `meetingNumber` and `password` are the arguments for the join.

**2. Trace where the token is made.** Find the code that creates the value passed as `jwtToken`. The plugin's security model says "Generate tokens server-side only," so token generation found inside the mobile app breaks the rule and belongs on a server.

**3. Search the app for the SDK secret.** According to the plugin, the SDK secret is never to be shipped in the app. If it turns up in what gets delivered to users, remove it.

**4. Check the JWT's lifetime and rotation.** The plugin's instruction is "Keep JWT short-lived and rotate aggressively." A long-lived Meeting SDK JWT that the app reuses without replacement does not meet this guidance.

An app passes the review when it calls `initSDK` and then `joinMeeting` with the arguments shown above, uses a server-generated JWT that is short-lived and frequently rotated, and contains no SDK secret.